A freelance integrator is building a small viewer for a travel agency that shows the messages exchanged with each client and recorded in HubSpot. He wants the subject line and the content of each message and needs the exact field names.

HubSpot keeps those messages as `emails` objects. Their key properties, as listed by the hubspot plugin in anthropics/claude-tag-plugins, are `hs_email_subject`, `hs_email_text`, `hs_email_html`, `hs_email_direction`, `hs_email_status` and `hs_timestamp`. Since emails are CRM objects like contacts or deals, he reads one record with the generic v3 endpoint and picks the fields with `properties`:

```
GET /crm/v3/objects/emails/{id}?properties=hs_email_subject,hs_email_text,hs_email_html,hs_email_direction,hs_email_status,hs_timestamp
```

Should the viewer later log new emails with `POST /crm/v3/objects/emails`, each create request has to include `hs_timestamp`, written as ISO-8601 or epoch milliseconds.